**Keeping an access key in the shell or in a profile**

Credentials for Claude Code on Amazon Bedrock can be limited to the current shell by exporting them, shown here for Bash or Zsh. The session token line is required only with temporary credentials:

```bash
export AWS_ACCESS_KEY_ID=your-access-key-id
export AWS_SECRET_ACCESS_KEY=your-secret-access-key
export AWS_SESSION_TOKEN=your-session-token
```

Before relying on an IAM user's access keys, note that AWS cautions against them for developing purpose-built software or handling real data. To store such a key in a profile under `~/.aws` rather than in the shell, the command is `aws configure`.